Before recommending a third-party marketplace to his team, Daniel opened each plugin's files and wrote down by hand every command and server they mentioned. The list took an afternoon.

`claude plugin validate` in Claude Code now does much of that reading. Version 2.1.333 (November 30, 2026) added a `Runs` list to its output, showing the commands and servers that a plugin's or marketplace's own files name.

The same release extended `claude plugin validate --json` with the names that a mod registers. A mod is plugin code that extends Claude Code through `$` calls and event hooks. The JSON output puts a mark on calls that may register other names, which tells Daniel where the list might be incomplete and which calls deserve a manual look.